**Q: If I want to see which blockchains are switched on in TRES, that's the Platform Collection category rather than Dashboard & Features, correct?**

Correct. In the setting categories of the tres-settings-management skill (TRES Finance plugin for Claude Code), Platform Collection controls which blockchains and exchanges are enabled, along with their sync boundaries and filters. Dashboard & Features instead controls which UI features are enabled, such as pivot tables, vesting, payments and multi-entity.

Three neighboring categories are worth knowing as well. Staking covers staking rewards tracking and position management. Reconciliation covers cross-org and subsystem reconciliation behavior. Reports covers scheduled report timing, format and content. All five belong to the ten categories that the skill tells Claude to offer for vague settings requests.